**Switching on the background mask in a Zoom meeting on Windows**

A meeting host with a raw streaming token who wants the background-removal mask, known as alpha channel mode, first asks the Zoom Windows Meeting SDK whether it can be enabled, then enables it. The check is `CanEnableAlphaChannelMode()`, and the switch is `EnableAlphaChannelMode(true)`, which returns `SDKERR_SUCCESS` when it works. To learn the present state, the app calls `IsAlphaChannelModeEnabled()`. All three methods live on `IMeetingVideoController`, as the Zoom plugin's capture guide shows.

```cpp
IMeetingVideoController* videoCtrl = meetingService->GetMeetingVideoController();
if (videoCtrl->CanEnableAlphaChannelMode()) {
    SDKError err = videoCtrl->EnableAlphaChannelMode(true);
}
bool isEnabled = videoCtrl->IsAlphaChannelModeEnabled();
```